# Template letter to an end customer who holds the EFS bucket

*For a platform that serves Claude through Amazon Bedrock with Enterprise Frontier Safeguards (EFS), when the end customer holds the S3 bucket and KMS key for retained prompts and responses.*

Dear team,

Because you hold the bucket, reviewing Safety Cases falls to you. A Safety Case opens when automated review finds possible misuse. You will see it as a Case file under `review-cases/`, listing the transcripts that were flagged.

Please read those transcripts and investigate. Then save your answer as `review-responses/CASE_ID.json`, replacing `CASE_ID` with the Case's ID. You have 7 calendar days from the Case's arrival.

If you find nothing wrong, the file looks like this:

```json
{
  "schema_version": 1,
  "case_id": "<id from the Case file>",
  "submitted_at": "2026-12-17T19:12:40Z",
  "determination": "no_violation",
  "policy_categories": [],
  "verdicts": []
}
```

Keep reviewer names and internal notes in your own records. A response that contains any field besides these six is dropped.

If you confirm misuse, change `determination` to `violation` and copy into `policy_categories` the Case's categories that you confirmed, with a limit of four. Use `other` when none of them fits.

Two lapses can cost you access to the models that EFS covers. The first is Cases that go unanswered while Anthropic can't reach us. If that happens, we ask our Anthropic account team for access back. The second is an outage of your key or bucket. Access must be restored within 24 hours, after which the end customers who use that bucket and key can lose model access.

Regards,
Your platform team